# How to get Claude Code voice dictation recording on Linux and WSL

Claude Code voice dictation (`/voice`, which requires a claude.ai account) needs a local microphone and a way to record from it. On Linux it uses a built-in native module and falls back to `arecord` or to `rec` from SoX, an audio tool, if that module can't load.

**1. Install SoX if asked.** When Linux shows `Voice mode needs SoX to record`, run the install command printed in the message, for example:

```
sudo apt-get install sox
```

**2. On WSL, add the PulseAudio backend.** `Voice mode could not find a working audio recorder in WSL` appears because WSLg carries audio over PulseAudio and not through an ALSA device. Install both packages:

```
sudo apt install sox libsox-fmt-pulse
```

The `sox` package by itself brings in the ALSA backend, which has nothing to record from on WSL because `/dev/snd` doesn't exist there.

**3. Confirm that the host has a microphone.** `Voice mode needs a microphone, and SoX couldn't open one` tells you that SoX is present but the machine has no audio capture device, as on a headless server or in a container. Move to a machine that has a microphone.

**4. Fix the cause before retrying.** Three failures within 10 seconds produce `Voice input is failing repeatedly and has been paused`, and dictation stays paused until 10 seconds have elapsed since the first of those failures. The usual reason is a host that can't capture audio: a headless server, a remote shell without audio passthrough, or a denied microphone permission. Verify a working input device, resolve the underlying problem, and then trigger voice again. Before v2.1.202, only start-up failures counted toward this pause.